**Ways to connect to a Remote Control session**

An active Claude Code Remote Control session, which runs on your machine and is viewable from other devices, accepts connections in three ways. You can open the URL that Claude Code displays in any browser, which takes you to claude.ai/code. You can scan the QR code shown alongside the URL to open the session in the Claude app; under `claude remote-control`, pressing spacebar toggles the QR code. You can also find the session by name in the session list at claude.ai/code or in the Claude app, where the mobile app's Code tab leads to the list.